**Organization policy and grant refusals during the apply**

An organization policy refusal, where a Google Cloud policy blocks the encryption key or the bucket, is handled by checking your other policies and then applying the Terraform file again. A grant refusal differs: Google Cloud declines a grant to an Anthropic account or to Cloud Storage, and you allow those accounts before reapplying. Both can occur while creating a customer-owned storage bucket for Enterprise Frontier Safeguards, Anthropic's beta that can keep Sealed Safety Data in your own cloud account.